Any edit made after a backup has to be made again once that backup is restored into self-hosted Claude Managed Agents. Say you archived an agent on Wednesday and then restored a backup from Monday: you need to archive that agent once more. The reason is that a restore puts four kinds of records back exactly as the backup held them, namely agents, environments, vault credentials, and sessions. Make the corrections through a client pointed at the old server.